When a planned study procedure carries a risk, the protocol should name the alternatives that were considered and say why they were left out. More broadly, it should set out every risk of taking part that the Principal Investigator (PI) foresees, whether physical, psychological, social, legal, economic or of another kind, in the short term and the long term alike. The clinical-trial-protocol skill in the anthropics/healthcare repository follows an FDA clinical protocol template that places these requirements in Section 2.3.1, Known Potential Risks.